# Questions and Answers on the Working Habits of Skill 9

**What is Skill 9?**
It is the Meta-Framework of the scientific-problem-selection skill in Anthropic's bio-research plugin. It guides users through Skills 1-8, from ideation to execution planning.

**What principles does it state?**
There are ten, each written as a preference: systematic over ad hoc, iterative over linear, documented over mental, integrated over fragmented, living over static, thoughtful over fast, honest over optimistic, prepared over surprised, flexible over rigid, and passionate over obligatory.

**Why does it prefer written plans and honest assessments?**
The framework gives a short reason for each. On documentation it says "Writing forces clarity", and on honesty it says "Rigor protects against wishful thinking".

**How does it structure a literature search?**
The search strategy has five parts. A researcher begins broadly with a field overview and then narrows to the exact approach. The other three parts are looking adjacent at related systems and methods, finding benchmarks for the state of the art, and identifying who the competition is.

**Which documents stay in use after planning ends?**
Skill 9 names four living documents, in keeping with its preference for living over static. Two follow a schedule and two respond to events:

| File | When it is used |
|---|---|
| `Decision_Tree.pdf` | Update monthly |
| `Risk_Matrix.xlsx` | Update quarterly |
| `Adversity_Playbook.pdf` | Consult in a crisis |
| `Parameter_Strategy.pdf` | Revisit if stuck |